The bash tool on the Claude API splits responsibility between Claude and your application. Claude's part is to determine which command to run, which it names in a `tool_use` block. Everything else belongs to the application: the shell process that executes the command, the timeout that deals with a command that hangs, and the safety checks that decide what is allowed. The application then reports the output back in a `tool_result` block.